**Q: I'm not a lawyer, and my use-case-triage output says "effective date: confirm with counsel" where I expected a date. Why?**

Your practice profile's `## Who's using this` section probably sets Role to Non-lawyer. For that role, the use-case-triage skill in Anthropic's ai-governance-legal plugin tells Claude to replace any uncertain effective date, phase-in, threshold or deadline with "effective date: confirm with counsel" (or "threshold: confirm with counsel"). The skill's reasoning is that someone unfamiliar with the `[verify]` tag, which marks a citation needing checking, reads the tagged date as certain.

The uncertain items are collected in a final section titled "Things I'm not certain about — ask your attorney to confirm before relying on this:", each listing what was said, what's uncertain and why it matters. Lawyer-role users keep the inline `[verify]` tags.